A greyed-out `issue` checkbox under Webhooks in a Sentry internal integration signals missing read permission on issues and events; granting it under Permissions comes before anything else. This matters when new Sentry issues should start fixes by webhook in the Sentry autofix quickstart from anthropics/claude-quickstarts, a step reserved for after the CLI route has succeeded. The integration, created at Settings > Developer Settings > New Internal Integration, points at `<tunnel>/webhooks/sentry`. Before `npm run dev` is run, its Client Secret is saved in `.env` under the name `SENTRY_CLIENT_SECRET`.